**Do I add thinking tokens on top of the estimate?**

*Anthropic's legal summarization cost table lists output tokens per summary. I assume that's only the visible text and thinking is extra?*

Thinking tokens are already counted. The output figures, 6,200 tokens per summary for Claude Opus 5.5 and 3,100 for Claude Haiku 5.5, include them. The token counts came from running the example summarization prompt in Anthropic's legal summarization guide on its sample sublease agreement. That request consumed about 105,000 input tokens on both Claude Opus 5.5 and Claude Haiku 5.5, which works out to roughly 1 token per 2.8 characters. Output length varies by document and by run, so your summaries may use more or fewer tokens.